A Claude Code user who wants to call a plugin's subagent personally can type `@agent-my-plugin:security-reviewer`. That invocation reaches the subagent (an assistant with its own instructions and context window) that the plugin `my-plugin` defines with `name: security-reviewer` in the frontmatter of a file under `agents/`. The plugin's name comes first and the frontmatter name follows a colon, which gives the full name `my-plugin:security-reviewer`.